**I set `worktree.location`, but `--worktree` ignores it. Bug?**

I expected it to move every Claude Code worktree out of my project folder.

This is expected, because the key is narrower than its name suggests. `worktree.location` chooses the folder on a remote machine where Claude Desktop SSH sessions create their worktrees. Without it, those worktrees go inside the project, in `<project-root>/.claude/worktrees/`.

The desktop app is the only reader of this key. The `--worktree` flag, the `EnterWorktree` tool, isolated subagents, and background sessions all ignore it. For Desktop SSH sessions, check your version as well: the setting requires Claude Desktop v1.44121.0 or later.